# How to Slim Down a Log-Analysis Agent Without Editing Its Past

A log-analysis agent on Claude Fable 5.1 collects long query results and rendered charts, so its context grows fast. Preserved thinking on the Claude API checks that the history before each replayed `thinking` block is unchanged, which rules out most client-side cleanup. These steps control size in a way that the check accepts.

1. **Find existing rewrites.** Run the diff script `prefix_diff.py` on consecutive requests. The line `messages[i] (user) content[j] (tool_result) changed at char N` usually exposes truncation of earlier results, and `content[j] (tool_use) changed` usually exposes an input normalizer or a `to_dict` call. The API names these edits `tool_results_rewritten` and `tool_use_rewritten`, both of kind `blocks_modified`.

2. **Cap query output at the tool.** Shorten a result before it is sent for the first time.

3. **Hand later clearing to the server.** Use context editing with `clear_tool_uses_20250919`, under the beta `context-management-2025-06-27`. A client-side prune is acceptable only at a declared boundary and only as a pure function of the growing history.

4. **Size charts once.** Downscale at ingestion. Dropping, downsizing or substituting a placeholder for an earlier image or document is `media_stripped`, printed as `content[j] (image) removed`.

5. **Return each chart in its tool's `tool_result`.** Server-side context editing can then clear it, and the client has no reason to strip it. Reserve `file_id` here for bytes that would drift.

6. **Treat a forced cap as a cost.** When images in user turns must be capped, strip deterministically down to cap-minus-headroom, meaning somewhat below the cap. Every crossing of the cap still counts as an edit.